**When a handle like `@team` is read as a file name**

A value that opens with an at-sign is treated by the Anthropic CLI (`ant`) as a pointer to a local file, and the file's contents replace it in the Claude API request. That holds for a body passed on stdin and for a structured flag value. To keep the character as ordinary text, prefix it with a backslash, giving `\@`, and leave the string unquoted or wrap it in single quotes.

```yaml
system: '\@team is how users address the whole group.'
```